**Q: I'd like to give my skill a friendlier label in Terraform. Changing `display_name` on `anthropic_beta_skill` is just a harmless in-place update, isn't it?**

No. In the Anthropic Terraform provider, changing `display_name` on an `anthropic_beta_skill` resource replaces the Claude skill, and replacement deletes every published version. Terraform also refuses the replacement while `deletion_protection` is `true`, its default, so you would have to set that to `false` and apply it first.

The attribute itself is optional. It is a single-line label of at most 255 characters, and if you leave it out, it defaults to the `name` in the skill's `SKILL.md` file. Setting it looks like this:

```terraform
display_name = "House SQL style"
```